An engineering manager finds the label `sql-style` too terse for her team's bundle of SQL instructions for Claude and would prefer something readable. She asks whether relabeling is a harmless edit.

The label is `display_name`, an optional argument of the `anthropic_skill` resource in the Anthropic Terraform provider (public beta). That resource manages a Claude skill, a directory of files with a `SKILL.md` at its root. `display_name` is a single line of at most 255 characters, and when omitted it defaults to the `name` in `SKILL.md`.

```terraform
display_name = "House SQL style"
```

On an existing skill the edit is destructive. Changing `display_name` replaces the skill, which deletes every published version. Terraform refuses the replacement while `deletion_protection` has its default value of `true`, so she would have to set it to `false` and apply that change first.